An engineer at a medical device startup is filling in a trial summary and is stuck on three boxes: who takes part, what stage the trial is, and where it runs. The Synopsis of the NIH/FDA clinical trial protocol template, bundled with Anthropic's clinical-trial-protocol skill in the anthropics/healthcare repository, explains each.

Study Population specifies the sample size, gender, age, demographic group, general health status and geographic location. Phase takes 2, 3 or N/A. The template notes that phase applies to drugs and biologics, so N/A is the choice that fits her device study.

For Description of Sites/Facilities Enrolling Participants, she writes a brief description of the planned facilities. She indicates only the general number of sites and whether the study is intended to include sites outside the United States.